**Helping a nervous coworker through Claude Platform on AWS sign-up by phone. Which alarming messages just need a button press?**

Two of them. The banner "Sign-up failed: Failed to enable OutboundWebIdentityFederation" can appear on the first submit. Have your coworker click **Continue** again, since the IAM enablement can take a moment to take effect.

Later, after following the setup link from the email, the browser might show "Signed in as a different account". The button to click there is **Log out and continue**. The page then reauthenticates with the email address that was entered during organization setup.